An engineer at a freight-tracking company is building an internal admin page for Claude Platform on AWS. The page should show which of the company's AWS KMS keys the organization has registered and let an operator add or remove one.

These records are customer-managed encryption key (CMEK) registrations, and five IAM actions under `aws-external-anthropic` control them:

| Action | Route |
| --- | --- |
| `RegisterKey` | `POST /v1/organizations/external_keys` |
| `GetKey` | `GET /v1/organizations/external_keys/{id}` |
| `ListKeys` | `GET /v1/organizations/external_keys` |
| `UpdateKey` | `POST /v1/organizations/external_keys/{id}` |
| `DisableKey` | `DELETE /v1/organizations/external_keys/{id}` |

The `{id}` segment is the key's KMS ARN, URL-encoded, so the admin page must encode the ARN before putting it in the path. Displaying registrations uses `ListKeys` and `GetKey`, adding one uses `RegisterKey`, and removing one uses `DisableKey`.